A retail bank's product manager is asked whether a language model can explain money matters to ordinary people at large scale, and whether doing so changes what customers actually do. She wants an example from a consumer finance company with a result attached.

Intuit is one such example. The company, a global financial technology platform for consumers and small businesses, integrated Claude into its AI financial assistant. Claude's job there was to generate clear and accurate tax explanations for millions of customers of TurboTax, Intuit's tax filing product.

Anthropic's case study on Intuit reports two effects: more customers successfully filed their taxes in 2024, and helpfulness ratings went up. The product manager can cite both, attributing them to Anthropic's case study and dating the filing result to 2024.